**"Permission denied" in a bash tool error result**

"Permission denied" is the shell's message for a permission failure, and an application implementing the Claude API bash tool (`bash_20250124`) relays it to Claude. The message fills the `content` field of a `tool_result` block, while `"is_error": true` marks the tool call as failed. The block travels in a `user` message:

```json
{
  "role": "user",
  "content": [
    {
      "type": "tool_result",
      "tool_use_id": "toolu_01A09q90qw90lq917835lq9",
      "content": "bash: /root/sensitive-file: Permission denied",
      "is_error": true
    }
  ]
}
```